On May 6, 2026, the half hour between 05:35PM and 06:05PM at Anthropic's developer conference in San Francisco, USA, included a session presented by Alex Albert, who spoke for Anthropic. The conference was Code w/ Claude 2026 San Francisco, and Albert's session was titled "The capability curve".